**Queueing a finished job's output for one more round**

Finished work usually goes to Claude in the next message, but async tools on the Claude Messages API have an exception. Say a database migration completes just as a response stops with an MCP connector call, or a server tool call, still lacking its result. Store the migration's outcome, return the response with no `user` message after it, and deliver the outcome once a response comes back unpaused. The signal for this delay is a `stop_reason` of `pause_turn`.